# Troubleshooting: Claude Code's Code Mode is off or won't resume

Code Mode is the experimental Claude Code feature in which Claude makes tool calls from JavaScript that it writes. The environment variable `CLAUDE_CODE_EXPERIMENTAL_CODE_MODE` controls it.

**The session says Code Mode will be on later.** The message reads:

```text
Code Mode (experimental) will be on after you quit and start Claude Code again the same way. This session uses the ordinary tools.
```

Code Mode is off in this session. Quit, launch Claude Code the same way with the variable at `1`, and look for the line containing `is on`.

**Your version may be too old.** Compare the output of `claude --version` with what your setup needs, which is v2.1.323 at minimum, and run `claude update` if it falls short. An update on the `stable` channel may not reach the needed version; either wait for `stable` or switch to `latest`.

**The variable is in a project's settings file.** Claude Code ignores it there, so that a cloned repository can't enable Code Mode for you. Move the `env` entry to your user settings, `~/.claude/settings.json`, which applies to every new session.

**A `0` remains somewhere.** Check your shell, `~/.claude/settings.json` and any `--settings` file. One `0` keeps Code Mode off even when another place holds `1`.

**Claude Code refuses to resume.** A Code Mode session can be resumed only with Code Mode on, so keep the variable at `1` when you run `claude --continue` or `claude --resume`.

**A resumed session has no Code Mode although the variable is set.** This is expected for sessions that began without Code Mode: they resume without it.